**`ant auth login --scope org:admin` and WIF rules as token sources**

The command `ant auth login --scope org:admin` yields an OAuth access token with the `org:admin` scope, which is the credential required by the Claude API's beta Archive Service Account endpoint.

```bash
ant auth login --scope org:admin
```

It is one of two ways to get that token. The other is a workload identity federation rule, where workload identity federation is abbreviated WIF. Neither route can be replaced by an Admin API key, which this endpoint does not accept.